**The difference that shows up in every diff**

Compare any two adjacent request bodies from a cached multi-turn Claude API conversation and one discrepancy inside the shared history keeps appearing: a block has a small caching annotation in the older request and lacks it in the newer one. This is harmless. The previously annotated block is still served from cache, and the real invalidator lies elsewhere. The annotation is the `cache_control` marker, which moved forward to the latest turn, so remove it before comparing.